**Q: `claude plugin tag` won't tag my release. What does it check?**

Claude Code's `claude plugin tag` command runs four checks before creating a plugin release tag:

1. It validates the plugin.
2. It confirms that `plugin.json` and the marketplace entry state the same version. This check applies when the plugin directory sits inside a marketplace checkout.
3. It requires a clean working tree under the plugin directory.
4. It refuses when the tag already exists.

Work through them in order: fix any validation problems, align the two version values, and clean up uncommitted changes under the plugin directory. Since the tag name is built from the manifest as `<plugin-name>--v<version>`, an existing tag means that version has been tagged before.